# Troubleshooting: rejected requests to Claude Platform on AWS

These checks apply to cURL and SDK calls to Claude Platform on AWS, the Anthropic-operated Claude API accessed through an AWS account. SigV4 is the AWS request-signing method that the platform accepts as an alternative to an API key.

**cURL returns a generic signature rejection.** Inspect the `--aws-sigv4` value, which has the form `aws:amz:<region>:<service>`. The service must be `aws-external-anthropic`, and the region must equal the one in the endpoint URL. A wrong service and a wrong region both produce the same nonspecific error, so verify each part. For an endpoint in `us-west-2`, the value is:

```text
aws:amz:us-west-2:aws-external-anthropic
```

**It is unclear whether to send `x-amz-security-token`.** The answer depends on the credential type. Temporary credentials, such as those from IAM roles, SSO or STS, need the header. With long-term IAM user credentials, leave it out. SDK clients make this choice automatically from the credential source.

**An Admin API call works, but a Messages API call does not.** Check for the `anthropic-workspace-id` header, which names the workspace that a request targets. Admin API requests can go without it, while inference and resource requests (Messages API, Models API, Files API, Claude Managed Agents) require it.

**The SDK client errors on configuration.** The beta client (`AnthropicAWS` in Python) fails when the workspace ID is missing, or when a region is needed and absent. Set `ANTHROPIC_AWS_WORKSPACE_ID` and `AWS_REGION`, or pass values when creating the client. The option names are `workspace_id` and `aws_region` in Python, `workspaceId` and `awsRegion` in TypeScript and PHP, and `WorkspaceID` and `AWSRegion` in Go.